`message_delta` and `content_block_delta` have similar names but different jobs in a Claude Messages API stream. The first holds message-level updates, namely `stop_reason` (why generation ended) and usage. The second holds incremental content and fires for each token or chunk. Code reading raw events takes the stop reason and token counts from `message_delta` and the generated text from `content_block_delta`.

```
event: content_block_delta
data: {"type":"content_block_delta","index":0,"delta":{"type":"text_delta","text":"Hello"}}

event: message_delta
data: {"type":"message_delta","delta":{"stop_reason":"end_turn"},"usage":{"output_tokens":12}}
```